**When a token covers only part of a Zoom API call chain**

A backend that runs several Zoom API calls in sequence may find that its OAuth token has permission for only some of them, because each step can need different scopes. The partner-built Zoom plugin for Claude, in anthropics/knowledge-work-plugins, addresses this with a pattern called graceful degradation, described in its authorization-patterns reference. That reference notes that its examples are implementation patterns for the developer's own application. Zoom's internal authorization mechanisms are something separate, and the graceful degradation code describes logic the developer builds, not how Zoom works inside.